**Valid values for `SELF_HOSTED_AGENT_PROXY_BLOCK_DANGEROUS_CLOUD_CALLS`? Proxy won't start since I edited it.**

Check for a typo, because the self-hosted Agent Proxy doesn't start when the list contains an unknown value. This environment variable, which adds best-effort blocks on sessions' risky cloud calls, accepts `all` or a comma-separated list drawn from five types: `secrets`, `credentials`, `compute`, `storage`, and `read-only`. A list looks like this:

```
SELF_HOSTED_AGENT_PROXY_BLOCK_DANGEROUS_CLOUD_CALLS=secrets,credentials
```

Prefer `all` wherever your sessions' work allows it. A call of one type can lead to access that another type blocks, so a partial list leaves routes open.